**Q: We've got no API budget, so we're weighing Zapier against a bot that clicks through the screens for us. How does the Claude for Manufacturing plugin compare those two?**

The plugin's custom-connector skill ranks Zapier higher on its seven-tier access ladder. A Zapier or iPaaS (integration platform) bridge is Tier 5. Its data is polled, so freshness is measured in minutes. Build cost is low, and Zapier and you share the maintenance. It is limited to the exposed triggers and actions, carries a per-task cost, and puts another vendor in the data path.

The clicking bot is Tier 6, screen-level automation (RPA). Freshness varies, build cost is high, and you maintain it constantly. It is also fragile and often prohibited by vendor terms.